The proposal-builder skill in Anthropic's small-business plugin (GitHub repository anthropics/knowledge-work-plugins) includes a pricing method reference, `pricing_method.md`. It tells Claude to price a proposal from what the business owner has actually charged. Three alternatives are ruled out: a general estimate, an industry average and a plausible-sounding number. The reference reasons that an owner who can see what a price was based on can sanity-check it in ten seconds, whereas a number that appeared from nowhere cannot be checked, so the owner rebuilds the whole thing by hand.